**As org admin, I'm tired of tickets asking me to attach team workspaces to our trace export. Can team leads do it themselves?**

Yes, for a Claude API telemetry destination whose **Workspaces** option is **Selected**. Someone with the developer role in the Claude Console organization and the Workspace Admin role in a workspace can add that workspace to the destination or remove it. On the OpenTelemetry settings page, they set the **Workspace** filter to their workspace and open the **More actions** menu in the destination's row.

Claude Platform on AWS is the exception. Its Console has no Workspace Admin role, so your IAM policy determines who can add a workspace to a destination or remove it.